# Grading RAG Answers with an LLM Judge

Retrieval augmented generation (RAG) lets Claude answer questions from a knowledge base. End-to-end evaluation measures whether the final answer is right. The Claude Cookbook guide "Retrieval augmented generation", published July 2, 2024, performs this check with an LLM judge, a model that grades another model's output. In its recorded run, Claude 3 Haiku generated the answers and Claude 3.5 Sonnet judged them.

For each question, the judge compares a Generated Answer with a Correct Answer, which is the reference. Its verdict comes back as XML:

```xml
<content>
<explanation>The Generated Answer is correct. ...</explanation>
<is_correct>true</is_correct>
</content>
```

The `<explanation>` element carries the reasoning, and `<is_correct>` holds either `true` or `false`.

Claude 3.5 Sonnet graded on substance in that run. An answer passed when it preserved the reference's core information, left out nothing critical and contradicted nothing. Different phrasing was accepted, and so was extra detail. An answer failed when it missed the key points, addressed a different topic or stated wrong figures. One response named the right three metric categories (accuracy, cost and speed) and still failed. It reported 92%, $0.03 and 50ms, while the reference gave 89.01%, $0.0004 per request and a 95th percentile response time of 1.61 seconds.

One reference answer in the guide's evaluation set describes model-based grading in general terms. To have Claude grade an LLM output, you supply both the output and a detailed rubric. Claude evaluates the output against the rubric's criteria and returns a simple judgment of correct or incorrect.